Scheduling events and checking who has opened an email are two jobs a user can hand to Claude through a marketplace plugin. Read statuses are served by the first pair of tools below, and calendar work by the second:

```
get_read_statuses
get_read_status_feed

create_or_update_event
get_availability
```

All four are listed for Superhuman Mail, an email and calendar assistant for Gmail and Outlook.